Rising Academies' Claude-based tools, the Rori math tutor for students and the Tari support system for teachers, had reached over 150,000 students across Sub-Saharan Africa, according to Anthropic's customer case study. A large number of students were using Rori in five named countries: Ghana, Sierra Leone, Nigeria, Kenya and Rwanda. The case study also reports that Rising Academies gave teachers 24/7 access to curriculum support and subject matter expertise with these tools.